Whether an agent should request approval before each change to a website, or proceed without asking, is left to the user in one Claude marketplace plugin. The same user also decides which actions the agent may take on each individual site. Both choices are described in the listing for the WordPress plugin, which builds and manages WordPress sites through conversation.